A beekeeping association wants its complete course handbook, roughly 250K tokens, produced as one piece. The volunteer developer has been gluing together two replies from Claude Opus 4.8, and the seam shows.

Extended output fits this job. It is a beta on the Claude API that raises a model's output ceiling in batches, up to 300K tokens. Both conditions matter: the request goes through batch processing with the beta, and the model is one of these:

- Claude Opus 4.6, 4.7, 4.8, 5 or 5.5
- Claude Sonnet 4.6, 5 or 5.5
- Claude Haiku 5.5

Without the beta in batches, each of these stops at 128K. Claude Opus 4.8 is on the list, so no model change is needed. When sizing `max_tokens`, the developer should leave room for any thinking, which counts against the limit along with the text.